**Which workshop tool fits a wiki, a CRM or a ticket system**

Start from the system that holds your data. If it is Zendesk, Linear or Jira, the mock to replace is `get_ticket`. Customer records in Salesforce, HubSpot or another CRM of your own belong behind `lookup_customer`. For content reached through the Notion API, the Confluence API or an internal wiki search, rewrite `search_knowledge_base`. All three are JSON-backed Python tools in the Claude Agent SDK workshop (`anthropics/agent-sdk-workshop`) and are suggested as early candidates for a real integration.